**Q: I plan to use "send the saved text and ask Claude to continue" as my universal recovery for any broken stream, on every model we call. Will that hold up?**

It has two limits. First, this recovery works for text only, so it isn't a fix for every kind of content in a streamed reply. Second, it applies to Claude 4.6 and later models, such as `claude-opus-5-5`. Within those limits, the Messages API request carries the original question as one user message and the saved text, with a request to continue, as a second user message. Earlier models are handled separately: Anthropic's streaming documentation covers them under error recovery, so look there for any model older than Claude 4.6.